Weeks after moving his fleet off the Enterprise Admin Console and back to MDM, a retail chain's administrator tidied the Claude Desktop profile and deleted lines that looked like leftovers from the move. The next morning, laptops opened with the console's settings again, and nobody had seen a prompt.

He had removed the key that held them on the profile. After leaving the console, the profile must keep a key that restricts the deployment mode, or `forceLoginOrgUUID` if the devices moved to standard Claude Desktop. On Claude Desktop 2.37337.0 or later, a device without the key silently returns to the console's configuration at its next launch. A user who was removed or whose sign-in expired sees the organization's sign-in screen or a **Restart required** prompt instead. Restoring the key takes effect at each device's next launch.